The `max` level of the Claude API's effort setting, which controls tokens spent per response, costs much more than the levels below it. Anthropic's example sweep on Claude Opus 5.5 measured about 5–10 times the output tokens of `xhigh` for one prompt over three runs. It belongs only on routes where a gain has been measured. The ratio depends on the prompt and the model, and not every Claude model supports `max`.